At month-end, an accountant for a payments startup notices that some of the company's token transactions have no fiat value. He wants to fix them, rerun the calculation and export the outcome. The `tres-cost-basis` skill in the TRES Finance plugin for Claude Code covers the whole job, because it manages cost basis end-to-end via the TRES MCP, the connector bundled with the plugin.

Its scope includes the strategy (FIFO, LIFO, AVG and others), triggering a recalculation, per-asset results and financial issues. It also handles missing fiat fixes, reevaluations/impairments, spec-ID rules and cost basis report exports. The accountant can therefore apply the missing fiat fixes, trigger a recalculation, read the per-asset results and export a report with this one skill.